The moment a chat project was created is reported alongside its activity metrics by Get Chat Project Usage, a beta Claude API endpoint that needs a Claude Enterprise plan and an API key with the `read:analytics` scope. The time is written as an RFC 3339 timestamp, for example `2019-12-27T18:11:19.117Z`. It is not always available: a project that was deleted before attribution was recorded shows null in its place. In each row of the `data` array, the field that holds this timestamp is `created_at`.